Dividing messages by conversations gives a law-school library's dashboard its "messages per chat" figure, and the figure sagged after November 20, 2026. Both inputs come from the `chat` object of `chat_cowork_unified_metrics` in List User Activity, part of the Claude Enterprise Analytics API.

The new session rule for Chat and Cowork unified, which reached chats gradually, treated the two inputs differently. A chat counted in `chat.distinct_conversation_count` on each day that it got a message, even a message that counted in `sessions`, so that count could be higher. Messages sent after the day's session started went to `sessions`. A session started at Claude's first successful Bash command, file creation, or file edit on a UTC day.

The developer should read `message_count` from both objects. An artifact tile needs similar care, since artifact counts could move between `chat` and `sessions`.